**Q: Blurring vs. tarnishment: what's the difference, and what defenses does the ip-legal triage check?**

Both are forms of trademark dilution, separated by the kind of harm. In the `infringement-triage` skill from the ip-legal plugin in Anthropic's claude-for-legal repository, blurring means harm to the mark's distinctiveness, and tarnishment means harm to its reputation. On the other side, the skill lists four defenses for Claude to consider: comparative advertising, news reporting, fair use and non-commercial use. This analysis is done under the federal TDRA (15 U.S.C. § 1125(c)) and any applicable state statute, and it requires a senior mark that is famous to the general consuming public.